An active Rystad Energy subscription is necessary before Claude can search Rystad's analytics library for a user, and the subscription has to include a particular entitlement. Users then sign in with their existing Rystad credentials. The entitlement in question is the one for Ask Analytics, the connector that links Claude to the library.